Before recommending a new tool to her agents, broker Ingrid wants a plain list of jobs it won't do, so that nobody plans their week around them.

For the BoldTrail plugin for Claude, the marketplace listing names four things that are not available: deleting contacts, bulk messaging, property listing search and BoldTrail account settings. Some of these sit close to features the plugin does have. It can add and update contacts but not delete them. It can send a text or an email to a contact but not message in bulk. It can manage a contact's property search alerts but not search listings. Ingrid can also tell her agents that scheduling texts and emails is not currently supported; messages are sent immediately, pending the user's review and approval.